The code-and-scripts checks are one group in the checklist for effective Agent Skills, which authors go through before sharing a Skill. Three of its items concern how the Skill's scripts are written:

* Scripts solve problems rather than defer to Claude.
* Error handling is explicit and helpful.
* Scripts have clear documentation.

A helpful error from a validation script points to the specific problem, for example by naming a form field that wasn't found and listing the fields that are available, which helps Claude fix the issue.